**Q: New to this API. When a user sets up or deletes a second sign-in step on their Claude account, does that get logged, and what details come with it?**

A: Yes. The Claude Compliance API activity feed at `GET /v1/compliance/activities` has two activity types for this. `two_step_verification_method_added` records that a two-step verification method was added to a user's account, and `two_step_verification_method_removed` records that one was removed. Both carry the same three required fields:

- `method_id`: the tagged ID of the verification method, a prefixed string such as `"tsvm_..."`.
- `method_type`: the kind of method that was added or removed.
- `user_id`: the tagged ID of the user whose method changed, such as `"user_01HX..."`.